**The chat round-trip in the Research Desk workshop and where its answers are kept**

The Research Desk is a hands-on workshop for Claude Managed Agents in Anthropic's GitHub repository anthropics/cwc-workshops. Participants build an equity research desk that reads SEC filings with `edgartools`, behind a self-hosted web console written in Next.js and TypeScript. The workshop is build-it-yourself: the `main` branch leaves several parts of the app unfinished as numbered stubs marked `TODO(workshop-N)`, where N is the stub's number.

Finished versions of those files are collected in the `research-desk/solutions` folder. Each one sits at the same path that it has in the app, so a participant who knows which app file holds a stub also knows where to look for the completed version.

One of the unfinished parts is the chat round-trip, in which a user sends a message to the head of research, the agent that runs the desk, and the reply is streamed back. Its two halves are in different files. The sending half is the `user.message` send, found in `src/lib/orchestrator.ts`. The streaming half is TODO 2, the SSE (server-sent events) event-stream proxy, and its file is `src/app/api/desk/stream/route.ts`.

The orchestrator file carries a second stub as well. It covers TODOs 1 and 7, because it holds the dispatch handler alongside the `user.message` send. Dispatch is how the head of research staffs the desk: it sends out one filing analyst per ticker through a custom tool that the app's own server fulfils. A participant who opens the solution for `src/lib/orchestrator.ts` therefore sees finished code for both of those TODO numbers in one file.